**Messages that precede session metadata in the Claude Agent SDK**

Code that takes the very first item from a Claude Agent SDK stream and expects session metadata can receive something else. The cause is a startup hook: if a `SessionStart` hook or a `Setup` hook executes while the session is starting, its hook lifecycle messages come out earlier. The session metadata follows them, in the `SystemMessage` whose `subtype` is `"init"`. Checking the subtype finds it reliably whether or not such a hook ran.